Sometimes the right response to an error in a Claude Managed Agents session (beta, Claude API) is simply to wait, because the server is already retrying on its own. A client may then see further `session.error` events of the same error type with this same status, followed by a single one marked `exhausted` once the server's retry budget is spent. The status that signals the waiting phase is a `retry_status` object whose `type` is `retrying`.